**Q: My job hangs forever, but only when the Claude Managed Agents session finished around the moment I reconnected. The live loop starts with `if (seenEventIds.has(event.id)) continue`.**

That line is the cause. The terminal event was already in the `events.list()` history response, so its ID is in your set. When the stream delivers it, `continue` jumps past your break conditions and the loop never exits. Let the seen-ID check wrap only the handler (TypeScript):

```ts
if (!seenEventIds.has(event.id)) {
  seenEventIds.add(event.id)
  handle(event)
}
if (event.type === 'session.status_terminated') break
if (event.type === 'session.status_idle' && event.stop_reason.type !== 'requires_action') break
```

Duplicates still skip `handle()`, while the terminal checks run on every event, seen or not.